An account executive named Tomás learns that a buyer he worked with for two years has left her employer. He wants to know where she went and what roles she held before, and he would prefer asking in an ordinary sentence to filling in filter menus.

According to ZoomInfo's Claude marketplace listing, the ZoomInfo connector lets users search 100M+ companies and 500M+ professionals with natural language. The same listing says that it tracks job changes and employment history, which is the part Tomás needs. With the connector added to Claude, he can describe the person in plain words and ask about her career moves. The coverage figures are ZoomInfo's own claims. The connector's tools for searching include `search_contacts` for people and `search_companies` for organizations.